**Q: I read a Claude Tag Bundle's plugins and got back the ID of a plugin we deleted. Is that a bug, and must I strip it out before updating?**

It's expected, and you don't have to strip it. With the Claude Tag API (beta, Claude Enterprise only), both reading and updating the plugins of a Bundle, the object that gives Claude tools in Slack, return this shape:

```json
{
  "type": "bundle_plugins",
  "bundle_id": "capp_011CZkZjLP1cWxj5EtMmdgbq",
  "plugin_ids": ["plugin_01Hq3vX8kZcN2mB7pR4tY9wL"]
}
```

The `plugin_ids` array can contain entries for plugins that don't load, and deleted plugins are one such case. An ID's presence therefore doesn't prove that the plugin runs. An update may include those non-loading entries just as you read them.